`model` and `service_tier` are the two grouping dimensions needed to derive Claude API per-token rates from Anthropic's Usage and Cost Analytics API. Apply them to both reads, `GET /v1/organizations/analytics/cost` and `GET /v1/organizations/analytics/usage`, so that each cost row can be divided by its matching token count. Three further dimensions, `context_window`, `speed` and `inference_geo`, are added where prices differ by them. The base grouping is passed like this:

```
group_by[]=model&group_by[]=service_tier
```